To stop chat search terms from appearing in request URLs, a Claude Enterprise organization using a customer-managed encryption key (CMEK) should update its members' mobile apps. Terms carried in a URL might be logged outside the organization's key, and older app versions send chat searches that way. The versions to reach are at least 1.260916 for Claude for iOS and at least 1.261123 for Claude for Android.